Some ways of cutting Claude API spend change what the model can do, and overshooting them costs quality. Adjusting budgets or effort, choosing another model, or moving to a multi-model architecture all fall in this group, the tradeoffs, and none is applied until an eval exists. Other changes leave output quality intact: caching prompts, batching requests, and tidying inputs, loops and outputs. A project with no eval can still be offered this second group, which `/claude-api cost-optimize` calls free wins.